Field crews at a geology survey firm work at remote sites known only by their map position. Ingrid, who schedules their travel, wants the planning app to list airports around each site so she can decide where crews should fly in.

Her developer can use `nearest-airports`, a component of the Amadeus Travel Builder plugin for Claude, made by Amadeus. According to the marketplace listing, it is for writing application code that calls the Amadeus Travel Builder APIs to turn a geographic coordinate, given as latitude and longitude, into airports within a radius. The radius is configurable up to 500 km, and results can be ranked by relevance.

The app would supply a site's latitude and longitude along with a chosen radius. If a narrow radius finds too little, Ingrid's developer can widen it, but 500 km is the maximum.